**The bug I want to report in Claude Code showed up across a few sessions this week. Doesn't `/feedback` only cover the session I'm in?**

It can cover more. As of Claude Code 2.1.141, released May 13, 2026, `/feedback` could include recent sessions in a report, for issues that span more than the current session. Two time windows were offered: the last 24 hours or the last 7 days. For a problem that came and went over the week, the 7-day window is the one that fits, while the 24-hour window suits something that began within the past day.